**Q: I left a blank Fusion design open so rfq-to-quote could build in it. Why is it supposed to make its own document instead?**

Create-from-scratch modeling in step 7 of `rfq-to-quote`, part of the Claude for Manufacturing plugin, always happens in a new document that the step creates itself. The rule holds even when the open document is empty, for two reasons: it is the user's document, and a replayed script has been seen to land geometry in an "empty" one.

The new document is named for the inquiry, line and revision, and its name is reported:

```
<inquiry>_L<line>_<part>_R<rev>
```

The step never builds in a document that holds anything else, and never in a customer's file.